**Q: I assumed my CLAUDE.md file and MCP servers only cost tokens once, when Claude Code starts up. So trimming them isn't worth the bother, right?**

That assumption is mistaken. Anthropic's webinar "Maximizing Value from Claude Code" says that CLAUDE.md and MCP servers add to every turn, which means you can be paying for startup context you don't use. The webinar describes a ten-minute cleanup that pays off in every session afterward. Run this command in Claude Code:

```
/context
```

It lets you see what CLAUDE.md and your MCP servers add to each turn. The second step of the cleanup is to cut whatever doesn't belong there.